**Q: Say I've spotted one trial that looks really close to ours. Am I right that the clinical-trial-protocol-skill's tools can pull its eligibility criteria from just the trial's ID?**

You're right. The clinical trials MCP server, which the clinical-trial-protocol-skill in Anthropic's anthropics/healthcare repository requires, has a tool named `get_trial_details` for this. It takes the trial's identifier, `nct_id`, for example "NCT04267848", and returns comprehensive details for that specific trial. Eligibility criteria are among them, along with the trial's outcomes, its study design and contact information. The server's other tool, `search_clinical_trials`, is the one used to search across trials.